**Why `claude.ai` can appear under essential telemetry**

An administrator of a third-party (3P) Claude Desktop deployment who combines `disableNonessentialTelemetry` with either `updateViaUpdatesHost` or `disableAutoUpdates` finds `claude.ai` under essential telemetry on the network requirements list. For most configurations the host was listed already, through auto-updates or nonessential telemetry. The Datadog intake hosts remain listed too, since they serve as the fallback. The cause is a change released on 2026-09-22 in v2.7032.0, which made `claude.ai` the first destination, in place of a direct path to Datadog, for performance timing telemetry.